At a language-tutoring startup, a developer needs a credential for a script that fetches the cases Anthropic sends for review. He looks for a narrow permission to tick and finds none.

On Claude Platform, access to the Safety Cases API (beta, part of the Compliance API) comes from a Console Admin API key. With the Compliance API turned on, an organization admin creates the key, and there are no scopes to select. While the Safety Cases API is available to the organization, every such key that is created gets access.

The key is broad. It also does everything else that a Console Admin API key does, such as managing workspaces. The startup should therefore limit who can create and hold these keys, and delete any Console Admin API keys that it doesn't need.